**Go, Amazon Bedrock, bearer token: what do the imports and the actual send look like?**

Three packages matter besides the standard library: Anthropic's Go SDK, its `bedrock` subpackage, and AWS's `aws` package, which provides `aws.Config`.

```go
import (
	"context"
	"fmt"

	"github.com/anthropics/anthropic-sdk-go"
	"github.com/anthropics/anthropic-sdk-go/bedrock"
	"github.com/aws/aws-sdk-go-v2/aws"
)
// ...
	cfg := aws.Config{
		Region:                  "us-west-2",
		BearerAuthTokenProvider: bedrock.NewStaticBearerTokenProvider("your-bearer-token"),
	}
	client := anthropic.NewClient(
		bedrock.WithConfig(cfg),
	)

	message, err := client.Messages.New(context.TODO(), anthropic.MessageNewParams{
		Model:     "us.anthropic.claude-opus-4-6-v1",
		MaxTokens: 1024,
		Messages: []anthropic.MessageParam{
			anthropic.NewUserMessage(anthropic.NewTextBlock("Hello!")),
		},
	})
	if err != nil {
		panic(err)
	}
	fmt.Println(message.Content[0].Text)
```

`client.Messages.New` sends the request, and `message.Content[0].Text` holds the reply. This model, Claude Opus 4.6, doesn't support API version `2026-10-21` on Bedrock, so pin the last major SDK version before it to avoid a possible 400 error.